The `workspace_id` field in Claude Platform's legacy Usage and Cost API reports shows `null` for the organization's default workspace. The default workspace does have a real identifier with the `wrkspc_` prefix, like any other workspace. The Usage and Cost Analytics API reports the default workspace's usage and cost under that identifier instead of `null`.